**Two Zoom executives on Claude: a comparison**

Anthropic's case study on Zoom quotes two people from the company about Claude's role in Zoom AI Companion, Zoom's AI assistant. One describes results already seen, and the other describes plans.

**Will Siegelin, Product Manager: what had changed.** On feature quality, Siegelin said: "The quality of our AI features has improved dramatically thanks to our ability to quickly integrate with the new models from Claude. We're seeing much higher user engagement and satisfaction, particularly with our automated meeting summaries and AI-assisted document creation." He also credited the partnership with Anthropic, along with other LLMs in Zoom's federated approach (its use of several third-party models), for letting Zoom keep innovating rapidly and respond quickly to customer requests for new features. On large customers, he said deploying Claude models let Zoom offer more enterprise-grade AI capabilities while meeting its largest customers' high standards for intelligence, reliability and security.

**Xuedong Huang, Chief Technology Officer: what was planned.** Zoom intended to expand AI Companion with a focus on cross-cultural communication. Huang said: "We're exploring ways to use Claude to break down language barriers in global meetings and automatically generate culturally nuanced communications. Our goal is to make Zoom an AI-first productivity hub that adapts to each user's unique needs." Huang presented this work as exploration.